**Q: Where do the skill files live in anthropics/launch-your-agent, and what's in them?**

As of the repo map dated 2026-06-15 in the repository's CLAUDE.md, the launch-your-agent skill was in `.claude/skills/launch-your-agent/`. That folder held a SKILL.md with 4 phases and a `references/` folder. The references covered the interview, cma-api, examples-bank, overview-template with `overview.css`, and a build-sheet example.

A separate file, `cma-primitives.md`, was a full inventory of Claude Managed Agents (CMA) primitives and limits taken from the live docs. It included scheduled deployments, at `/managed-agents/scheduled-deployments`. The map also listed a copy of the skill installed at `~/.claude/skills/launch-your-agent/` for testing. The two copies were to be kept in sync, with the repo as the source of truth.